**Where a skill's test cases are kept**

Prompts, descriptions of successful results and input file paths for testing an Agent Skill belong in one JSON file within the skill directory itself. Every case becomes an object with `id`, `prompt`, `expected_output` and `files`, collected in an `evals` array next to the `skill_name` field:

```json
{
  "skill_name": "csv-analyzer",
  "evals": [
    {
      "id": 2,
      "prompt": "there's a csv in my downloads called customers.csv, some rows have missing emails — can you clean it up and tell me how many were missing?",
      "expected_output": "A cleaned CSV with missing emails handled, plus a count of how many were missing.",
      "files": ["evals/files/customers.csv"]
    }
  ]
}
```

The path for this file is `evals/evals.json`.